**Q: Want to screenshot one component in one state in the Verifiable React sample. Is there a URL for that?**

There is. Verifiable React, the todo app in Anthropic's anthropics/cwc-workshops repository, gives every unit × fixture pair a deep-linkable route. A unit is a registered component or feature, and a fixture is one of its named render configurations. The route pattern is:

```
/verify/:unit/:fixture
```

Visiting it mounts only that unit, in a known state and with no app shell around it. An agent or Playwright can navigate there, observe the unit and read the result. For a clean screenshot, append `?chrome=0` to the URL.